**A header and one line: the empty-memory response**

A listing with a single size-and-path line under its header means the memory directory exists and holds nothing yet, because that line describes the directory itself. Claude 4 and later models check their memory directory before starting a task when the memory tool is enabled, so a new store receives this `view` of `/memories` right away, and it is not an error. In the Python and TypeScript SDKs, the root is created ahead of that first call by `BetaLocalFilesystemMemoryTool`, which returns this short listing.